**Q: We're a small team on Claude without an identity provider. Am I right that we can still use plugin auto-connect?**

Yes, provided your plan is eligible. Claude's plugin auto-connect, announced in beta on November 3, 2026, is open to admins on eligible Team and Enterprise plans, and no identity provider is needed. An admin configures the plugin one time, and from then on members with a matching email are connected automatically when they log in to Claude. The limit to check is on the connector's side: auto-connect works only with connectors whose provider supports it, so confirm support for each connector you want to use.